`builtinBrowserEnabled` is the managed configuration setting that turns on the built-in browser in Claude Desktop on third-party (3P), the desktop app that sends model inference through a provider the organization configures. An admin sets it to `true` and then restarts Claude Desktop:

```json
"builtinBrowserEnabled": true
```

Admins who manage the app from the Enterprise Admin Console can turn the browser on there instead. Anthropic's changelog described both routes on Sep 17, 2026.